Two messages arrived in Grace's inbox in the same week. One was a promotional email that claimed to come from Anthropic, and the other offered her a chance to buy shares in the company behind Claude. A retired teacher and everyday Claude user, she has been judging such mail by whether the logo looks right.

The Claude Help Center (support.claude.com) offers a better reference in its "Privacy and legal" collection. The article "Official Anthropic marketing email addresses" is the one to open for the promotional email, since its subject is the addresses that Anthropic officially uses for marketing. For the share offer, the collection has "Unauthorized Anthropic stock sales and investment scams". Grace can reach both at https://support.claude.com/en/collections/4078534-privacy-and-legal and read them before she replies to either message.